**The `COMPOSE_FILE` value after console setup**

`COMPOSE_FILE=docker-compose.yml:docker-compose.oidc.yml` is the setting under which `docker compose` commands run once the console is set up on a self-hosted Claude Managed Agents Compose server. A shell that doesn't keep variables between commands needs the assignment in front of each Compose command, starting with the console setup and continuing afterward.

```bash
COMPOSE_FILE=docker-compose.yml:docker-compose.oidc.yml \
  docker compose logs -f cma-server
```